A Python worker for a podcast transcription service polls Claude Managed Agents over raw HTTP with a 30-second timeout. One morning it is found still blocked on a request from hours earlier.

The timeout never measured total time. `requests` `timeout=(c, r)` and `httpx.Timeout(n)` are per-chunk read timeouts that reset on every byte, so a trickling connection can block indefinitely. A hard deadline needs `time.monotonic()` tracked at the loop level, with an explicit exit:

```python
import time

def consume(chunks, handle, seconds):
    deadline = time.monotonic() + seconds
    for chunk in chunks:
        if time.monotonic() > deadline:
            raise TimeoutError("wall-clock deadline passed")
        handle(chunk)
```

Here `chunks` and `handle` are the worker's own iterator and callback. The preferred route for receiving session events is the SDK's `sessions.events.stream()` or `sessions.events.list()` in place of hand-rolled HTTP.